After an upgrade to a newer Claude model, a news aggregator's headline-rewriting service shows higher output charges on the Claude API, although the headlines are the same length as before. The old setup never had the model reason ahead of its answer.

This pattern fits a move to a model where thinking, the reasoning done before the visible reply, is always on. A workload that ran without thinking can bill more output tokens once it moves to such a model. On those models the effort parameter, `output_config.effort`, is the main control over thinking spend.

The team should try lower effort levels against its evaluation set, since effort exchanges capability for cost. Disabling thinking is not a safe shortcut: some current Claude models reject a disabled or budgeted `thinking` configuration with a 400 error.